**Can Claude look things up in my own database or project tracker?**

*I'm new to the Claude API. Our team keeps everything in a database and a project management app. Is there some way for Claude to get at that information?*

Yes, through tools. Claude can't check your database, your files or your project management software by itself. In the Claude API, a tool is a function that you define and expose to Claude, and it's how Claude gets access to external data and actions. You describe what the function does and which inputs it takes, and Claude decides when to call it. In a real application, a tool usually wraps a function that you already have, so a database lookup in your codebase can become a tool once you describe it.